**Persisted event fields in Claude Managed Agents**

A persisted event in a Claude Managed Agents session always has three fields: `id`, `type` and `processed_at`. The last one is an ISO 8601 timestamp, written when processing of the event finishes. Events that you send through `POST /v1/sessions/{id}/events` show `processed_at` as `null` for as long as they are queued behind earlier events. Three sent event types skip that state: `user.define_outcome`, `user.custom_tool_result` and `user.tool_result` are processed on receipt.